**An MCP call ran without approval, and no error appeared**

A tool call that was supposed to wait for a person can run anyway, and a tool that was supposed to be off can remain enabled, with no error in either case. One cause in the Claude Managed Agents beta on Amazon Bedrock is a per-tool entry whose name corresponds to no tool. The unapproved call is possible under the `auto` and `always_allow` permission policies. Writing `search_tickets` where the AgentCore Gateway's name is `tickets___search_tickets` is an example. The place to look is the MCP toolset's `configs`.